An orchestra's lone developer wants a local copy of all past Claude events for a season-planning retrospective. His draft saves its position before writing rows to the database, so a crash between the two steps would lose a page.

The production pattern for the Compliance API Activity Feed is a backfill loop, which pages toward older activities. It starts from the stored cursor, or omits `after_id` to start from the beginning. It repeats with `after_id=<last_id>` until `has_more` is `false`. The final `last_id` is persisted only after every page it covers has been stored.

```text
cursor = stored_cursor
loop:
  if cursor is not null:
    page = GET /v1/compliance/activities?after_id={cursor}&limit=100
  else:
    page = GET /v1/compliance/activities?limit=100
  store(page.data)
  if page.last_id is not null:
    cursor = page.last_id
  if not page.has_more: break
persist(cursor)
```

A failed request does not advance his position, so he can retry it with the same cursor.